**Hosted on Azure: what is stored where**

Hosted on Azure is a Microsoft Foundry hosting option for Claude models, usable from Claude Desktop on third-party (3P). Under it, Anthropic processes prompts and completions on Azure infrastructure and stores retained content there too. Retained content includes material that Anthropic's safety systems flag for Anthropic to review. A second category is kept elsewhere: operational data containing no prompts or completions is stored on Anthropic's systems outside Azure. Safety classifier scores, identifiers, and usage and billing data are examples of it.